"Beta header" is the term for a header that opens experimental features and new model capabilities to a developer while they are not yet part of the standard Claude API. Webhooks in Claude Managed Agents, which report major state changes to a registered endpoint, are one feature at that stage. The beta header tied to them is `managed-agents-2026-04-01`.